A build engineer, Oleg, moves a multi-agent audit from his terminal into an unattended `claude -p` job. He expects the familiar question about running the plan and wonders what controls the launch when nobody is there to answer.

The audit is a Claude Code dynamic workflow, a script that orchestrates many subagents (available on paid plans, with API access and on supported cloud platforms; Pro needs it turned on in `/config`). In `claude -p` and in Agent SDK applications, Claude Code never shows the workflow approval prompt. The launch is a call to the Workflow tool, and that call passes through the same permission evaluation as everything else in the session.

Deny rules, ask rules and `dontAsk` mode therefore all apply to it. Oleg should check those first if the run doesn't start, then approve the call deliberately, for instance with an allow rule.